**Suppose Field monitor finds five papers making one argument. Do I get five summaries?** I'd rather not read the same idea five times.

You're meant to get a single write-up. The prompt of the Field monitor quickstart for Claude Managed Agents groups posts into clusters by theme, not by source, and titles each cluster by its claim or shift. Its example prefers "inference-time scaling beats more params for reasoning" over "5 papers about o-series models".

Each cluster has three parts: a one-paragraph synthesis, the 2-3 strongest sources, and finally a "so what" line. That last line says whether the finding changes how a builder should do something today or is lab-only.